**A sales day with the HubSpot Sales plugin: a walkthrough**

Consider a salesperson whose team keeps its contacts and deals in HubSpot, the CRM (customer relationship management system) that holds its sales records. She uses HubSpot Sales, a plugin from the Claude plugin marketplace (claude.com/marketplace/plugins/hubspot-sales) whose skills are meant to span the whole sales day, so that she can run her HubSpot workflow directly from Claude. The steps below follow what the plugin's listing says it can do.

**Morning.** She starts by asking for her brief, and the plugin gives her a prioritised morning brief. She also has new contacts and deals to add, which the plugin imports into HubSpot.

**Before a call.** A call is coming up, so she asks Claude to help her prepare. The listing says the plugin preps for any call with full CRM context.

**After the call.** To log the call, she describes what happened. From that description the plugin logs the call and updates the HubSpot records.

**Following up.** She then wants to send the prospect a message. The plugin drafts a personalised follow-up that is grounded in the history of the deal.

**Checking the pipeline.** Later she reviews her pipeline, the set of deals she has in progress. The review surfaces deals that are stalling.